Comparing implied with realized volatility, alongside a look at the volatility surface and the option Greeks, is the job of the `/analyze-option-vol` command in the LSEG Financial Analytics Plugin. For the underlying domain knowledge, namely how to interpret a vol surface, the SABR model, Greeks and implied vs realized vol, this partner-built plugin for LSEG financial data carries a skill named `option-vol-analysis`.